**I'm trying Managed Agents after using the Messages API. Do I have to configure thinking between tool calls differently?**

There is nothing to configure in Managed Agents. Interleaved thinking, Claude's reasoning between tool calls, belongs to adaptive thinking. Managed Agents sets adaptive thinking itself, so interleaving is always on there. In the Messages API it is on by default, also as part of adaptive thinking. A Python request that lets you read the reasoning passes:

```python
thinking={"type": "adaptive", "display": "summarized"},
```

Two models are exceptions: Claude Opus 4.5 and Claude Haiku 4.5 interleave only in beta on the Messages API, with the deprecated extended thinking and the `interleaved-thinking-2025-05-14` header.